**AWS and Google Cloud buckets compared in `anthropic_beta_external_storage`**

The Anthropic Terraform provider (public beta) describes External Storage, a bucket in an organization's own cloud account that receives inference data, through the `anthropic_beta_external_storage` data source. Its read-only `provider_config` has a nested attribute for each cloud.

| | `provider_config.aws` | `provider_config.gcp` |
|---|---|---|
| Owner | `account_id`, the 12-digit ID of the AWS account that owns the bucket | `project_number`, the number of the Google Cloud project that holds the bucket |
| Name | `bucket_name`, without `s3://` | `bucket_name`, without `gs://` |
| Location | `region` | `region` |

Identifiers can differ as well. The required `external_storage_id` argument takes an ID that begins with `estrg_`. The exception applies through Claude Platform on AWS, where storage with a `provider_config.type` of `aws` uses the bucket ARN, `arn:<partition>:s3:::<bucket_name>`. Here `<partition>` is the partition of the bucket's region, and the read-only `id` has the same form.

Setup order is shared: a create activates the storage and Anthropic checks the bucket at that point, so the bucket and Anthropic's access must be ready first. Google Cloud Storage adds a delay, since access takes 10 minutes to work after it is granted.

The `setup_template_version` attribute separates S3 from other storage. It records the version of Anthropic's setup template whose IAM role names the storage was found to use at activation. When no version was recorded, as for storage not on S3 or storage not yet activated, it is null.